Late in earnings season, an equity research associate notices that changing a growth assumption leaves one projected line unmoved. Someone may have typed a number over a formula, and she wonders what else could be hiding in the workbook.

The `debug-model` command in the financial-analysis plugin of Anthropic's anthropics/financial-services repository tells Claude to audit a financial model for five kinds of problem: broken formulas, balance sheet imbalances, hardcoded overrides, circular references and logic errors. Her suspicion matches the third item, since a hardcoded override is a typed value sitting where a formula should be. A circular reference is a calculation that depends on its own result, and a balance sheet imbalance means the two sides of the balance sheet disagree.

She supplies the path to her .xlsx file, and the command requests all five checks in a single audit. The repository stages every output for human sign-off.